# From model to screen: how a Claude Sonnet 5.5 update reaches the user

A person watching an agent work sees an update only if the model writes one, the Claude API returns readable text for it, and the client draws that text. Each of these stages has its own control on Claude Sonnet 5.5.

**Writing.** Between tool calls, Claude Sonnet 5.5 writes notes on what it just found and what it will do next. An instruction like "hold all findings for the final response" holds these back and should be deleted first. The system prompt can then ask for updates at fixed moments, such as one line describing the plan before the first tool call and a brief recap at the end. Claude Sonnet 5.5 follows such instructions, which help most in human-in-the-loop work.

**Returning.** Length determines the container. A short remark arrives as a `text` block. A note that runs past a sentence or two arrives as a progress-update `thinking` block, and at the default `thinking.display` that block's text is empty. With adaptive thinking, two things fill it with a summary: `display` set to `"updates"` inside `thinking` (spelled `display_` in Ruby and `Display` in C# and Go), and the `thinking-display-updates-2026-08-18` beta sent in the `anthropic-beta` header. The setting without up-front thinking needs neither, since its blocks already contain summaries:

```text
thinking: {"type": "between_tools"}
```

Adding `display`, or any other `thinking` field apart from `type`, to that object produces a 400 error.

**Drawing.** A client that shows only `text` blocks can appear silent through a long agentic turn. Chat interfaces and other products followed in real time should also render every `thinking` block that has text.